Resending the identical request is a valid recovery when threshold compaction (beta) on a Claude API message thread returns a `compaction` block with `null` content. The API stored nothing from the request that reached the trigger, so a continue request should reuse its `previous_message_id`. The resend prompts another summary call, which might fail too, for example when the request has `tools`. After `stop_reason` `"refusal"`, it might be refused again; prefer writing your own summary (not while an async tool call is running) or sending the full conversation without `thread`.